**Building a dashboard for a multi-agent Managed Agents session. Can one connection show every subagent's words and MCP output as they're being produced?**

One connection can't do that. A live preview in Claude Managed Agents (beta) covers assistant text only, and only on the thread that the connection is reading. Activity on any other thread is never previewed there, and the session-level stream's previews stay scoped to the primary thread.

To watch a subagent write, open that subagent's own stream at `GET /v1/sessions/{sid}/threads/{tid}/stream` with `event_deltas[]` set to `agent.message`, and run one accumulator per connection.

MCP output is out of reach for previews on any stream. Tool use, tool results and MCP results are never previewed, so no `event_start` or `event_delta` arrives for them, whichever thread you read.